**`tools.mcp_toolset.mcp_server_name`**

This optional string is the name of the MCP server that an MCP toolset refers to, in the Anthropic Terraform provider's `anthropic_beta_bedrock_agent` resource (a Managed Agents agent on Amazon Bedrock). It is 1-255 characters long and must match a server name from the `mcp_servers` array. The entry below assumes that `mcp_servers` holds a server named `docs`.

```terraform
tools = [{ mcp_toolset = { mcp_server_name = "docs" } }]
```